**I'm new to this. Our app uses web search and code execution on Claude Platform, and we're about to turn on customer-managed keys. Does the data those tools save get our key too?**

It does. Under customer-managed encryption keys (CMEK) on Claude Platform, data that these tools and features store at rest is encrypted with your key:

- web search and web fetch
- code execution, bash and text editor
- MCP connector (beta)
- structured outputs
- advisor tool (beta)
- computer use and browser use
- context management (beta)

Structured outputs carry one condition. In CMEK organizations they are turned off for Claude Fable and Claude Mythos models, so their coverage applies when you use other models.